A community theater stops working with a playbill-writing service and cuts the tie to its Claude account. A few queued jobs still run with the theater's credential. The first fails with a 403, the next with a 401, the third with a 403 again, and the developer suspects two separate bugs.

Both responses can come from one event. In linked billing, which is in beta on Claude Platform, a connection is the record tying a customer's Claude organization to one of your user profiles. Once it ends, each request made with its access token can get either 401 `authentication_error` or 403 `user_profile_billing_not_authorized`, in no fixed order.

The service's error handling shouldn't expect one to come before the other. A 401 alone also doesn't prove that the connection ended, since expired tokens and tokens replaced by a refresh produce it too.